`disabled` and `between_tools` are thinking types to remove from Messages API requests when migrating to Claude Opus 5.6. Remove `disabled` if you start from Claude Opus 5, 4.8, 4.7, 4.6, 4.5, 4.1, or Claude Sonnet 5. Remove `between_tools` if you start from Claude Sonnet 5.5. Thinking budgets also go: from Claude Opus 4.6, 4.5, or 4.1, replace them with an effort level.